Some tool requests reaching a hotel-occupancy reporting agent carry a `caller` field, and the developer, treating them like any mixed turn, assumes that the sandboxed script has yet to begin.

With programmatic tool calling on the Claude API, the client `tool_use` block comes from code running in the `code_execution` tool rather than from Claude directly. Its `caller` field names the `code_execution` block that issued the call. The response resembles an ordinary mixed turn, in which a server tool is deferred until client results arrive, but here the code has already started and is paused for those results.

The agent runs its room-count lookup and sends a user message with only `tool_result` blocks, one per `tool_use` block. It also passes back the `id` from the response's `container` field. That request resumes the paused execution instead of launching a deferred tool.